**I tallied my messages and tool definitions carefully, and I thought those were the only things the Claude API bills as input. Is something else being added?**

Yes. When a request uses `tools`, the Claude API automatically includes a special system prompt that enables tool use. Its tokens are added to your normal input and output tokens to calculate the request's total cost.

Two things set its size: the model, and the value of `tool_choice`. The values `auto` and `none` share one count, and `any` and `tool` share another. On Claude Opus 5, for instance, those counts are 286 and 406 tokens.

Such counts assume at least one tool is provided. A request with no `tools` and a tool choice of `none` uses 0 additional system prompt tokens.